In a restaurant-supply ordering app, one unanswered approval prompt blocks every stock check behind it, and the prompt stays open after a colleague approves from another device.

The TypeScript reference custom tool loop for Claude Managed Agents (beta, SDK 1.19.0 or later) answers calls side by side. `steps` maps a key made of step name and call ID to a function that prompts or runs the tool. `tasks` maps the same key to an `AbortController`:

```typescript
for (const [key, task] of tasks) {
  if (!steps.has(key)) task.abort();
}
for (const [key, start] of steps) {
  if (tasks.has(key)) continue;
  const task = new AbortController();
  tasks.set(key, task);
  start(task.signal).catch((error) => {
    if (task.signal.aborted) return;
    console.error(error);
    process.exit(1);
  });
}
```

Once another client's allow is processed, the prompt step is no longer needed and its task is aborted. Prompt and tool functions should stop when their signal aborts. All tasks are aborted when the loop ends, and a failure in a task that wasn't aborted exits the process.